Every command in a bakery-ordering assistant's setup script ends with an extra step that trims the JSON and strips quotation marks. The developer would like to drop that extra tool from the build machine.

The `ant` CLI for Claude Platform can do both jobs itself. `--transform` takes a GJSON path expression and filters or reshapes the response before it prints. `-r`, also spelled `--raw-output`, prints string results without their surrounding quotes, as `jq -r` does. Together they capture the ID of a new agent, a beta resource:

```bash
AGENT_ID=$(ant beta:agents create \
  --name "My Agent" \
  --model '{id: claude-opus-5-6}' \
  --transform id --raw-output)
```

Error responses have their own pair of flags. `--transform-error` and `--format-error` work like `--transform` and `--format` but apply when the API returns an error.